Three tools, named FindDataTool, RunDataTool and SuggestImprovementTool, appear together under the Tools heading of one Claude marketplace listing. That listing describes a plugin for asking questions about data, analyzing performance, and building dashboards, summaries and briefs. The plugin that supplies this set of three is Voyado Customer Engagement.